**I've been keeping all my API stuff in Postman for years. If I hook it up to Claude, what would I actually be able to get done by typing a prompt?**

The Claude marketplace listing for the Postman connector says that Postman's MCP server lets you prompt AI to automate work across your Postman collections, environments, workspaces, "and more." In practice that means asking in plain language for changes to the things you already organize in Postman and having the AI carry them out through the server's tools. That description is the listing's own claim, and it names collections, environments and workspaces as examples without presenting them as the complete scope.